Two developers at a veterinary-clinic software company split an upgrade to Claude Sonnet 5.6. One owns an appointment-reminder writer that sends requests through the Messages API. The other owns an inventory-reordering agent built on Claude Managed Agents. They plan to work through the same instructions side by side.

Only the first developer should use the Claude Sonnet 5.6 migration guide, because that guide covers Messages API code. It gives her the new model ID, `claude-sonnet-5-6` on the Claude API, along with the settings that return errors, the thinking changes, and a checklist for each starting model.

The reordering agent takes a different route. Claude Managed Agents has separate steps for moving an agent to a new model, and the second developer follows those steps in place of the Messages API instructions.